**Q: Is there a way to look at Reddit from inside Claude Desktop without switching to a browser?**

Yes. Reddit MCP Buddy is a plugin listed in the Claude marketplace on claude.com, and its purpose is to let you browse Reddit directly in Claude Desktop. Its listing names three main activities: searching posts, analyzing users, and exploring communities. The listing describes the plugin as bringing "the entire Reddit ecosystem to Claude Desktop," and it has an "Add to Claude" button. With Reddit MCP Buddy added, you can search for posts on a topic or look at a subreddit, which is a Reddit community, from within Claude Desktop.